`start.sh` and `on-work.sh` are the two host scripts of the self-hosted Docker demo in Anthropic's claude-quickstarts repository. `start.sh` builds the image, then execs the poller with the environment ID from `claude-lock.json` and the environment key from `.env`:

```sh
ant beta:worker poll --on-work on-work.sh
```

`on-work.sh` runs once per claimed work item. It starts an attached `--rm` container for the session and returns when that container exits. Extra `docker run` flags, such as resource limits or networks, are supplied through `SANDBOX_DOCKER_RUN_ARGS`.